**Q: I'm going through my automations before the old QuickBooks connector shuts off, and I want to find everything touching customers or invoices. What tool names should I search for?**

The "[Retiring] Intuit QuickBooks" connector for Claude lists seven such tools. The two customer tools carry the `qbo_contact_` prefix, and the five invoice tools carry `qbo_sales_`:

```
qbo_contact_create_customer
qbo_contact_search_customer
qbo_sales_create_invoice
qbo_sales_update_invoice
qbo_sales_delete_invoice
qbo_sales_duplicate_invoice
qbo_sales_get_invoices
```

Watch the last name, which ends in the plural `invoices` while the other four invoice tools end in the singular `invoice`. The connector stops working in January 2027, and its listing says to migrate automations and skills after connecting the replacement.